Claude surveys have a setting for where they appear, with three possible choices: Cowork, Chat, or both. The admin makes this selection while creating the survey under Analytics > Surveys, after choosing the audience and before reviewing the questions. Surveys are short in-product questions about how users work with Claude, and they are available in beta for Enterprise plans.